`mcp_servers` is the setting that points Launch Radar, a Claude Managed Agent template in anthropics/claude-for-legal, at a launch tracker. The user edits it in two files, `agent.yaml` and `subagents/tracker-reader.yaml`, entering the tracker's MCP URL. A team that uses only one of Jira, Linear and Asana drops the other two. For a tracker outside that list, the user swaps in the MCP they do use and updates the system prompt of `tracker-reader`, the worker that reads tickets.